Suppose a Team or Enterprise owner wants to stop Claude from using its own browser in Claude Cowork, and to stop users from opening it, while leaving the Claude in Chrome extension and the browser in Claude Code as they are. Turning off the organization's Built-in browser setting does exactly that. An owner who also wants Claude in Chrome disabled needs to handle it separately, in Organization settings > Claude in Chrome.